**Q: I verified my GitHub link on my Claude profile a few months ago and now the check mark is gone. I thought that was permanent?**

It isn't permanent. The check mark on a Claude profile's GitHub link lasts 90 days, and after that you can verify again. To do so, click "Verify" for the GitHub link and sign in to GitHub. The check mark also disappears if you change or remove the link, so an edit to it could be the cause as well. A profile holds one GitHub link, and adding or changing links requires a paid plan. Claude profiles are in beta on Ultra plans.